**How long a Claude Agent SDK hook callback may run**

When you say nothing about time limits, a Claude Agent SDK hook callback gets the default timeout of its event, applied by Claude Code. Those defaults are the ones used for `command` hooks. To choose a different limit, give a number in seconds, not milliseconds, on the matcher entry that registers the callback, in either Python or TypeScript. That entry must always list its callbacks in `hooks`, typed `HookCallback[]`, while `matcher` and `onFailure` can be left out. The time limit is optional too, and its option name is `timeout`.